Amara uploaded her Claude Code plugin catalog to a web server, and colleagues added it by its `marketplace.json` URL. Installing the formatter then failed with this message:

```
its marketplace entry path does not stay inside the marketplace directory
```

When a marketplace is added as a bare `marketplace.json` URL, Claude Code downloads that single file and nothing around it. Amara's entry in the `plugins` array has a `source` of `./plugins/formatter`, a relative path to a folder that never reached the user's machine.

She can fix it in either of two ways. One is to give every entry a source that can be fetched independently, such as a `github` repository or an `archive` URL. The other is to move the marketplace into a git repository, in which case Claude Code clones the whole tree.